A startup is building a coding agent on Claude that searches large repositories. Before indexing, the developer sees that 1024 numbers per snippet is more than he wants to store, and he considers writing his own compression step.

He uses `voyage-code-4`, a code retrieval model from Voyage AI (Anthropic has no embedding model). Voyage AI models that support multiple output dimensions generate Matryoshka embeddings, which hold coarse-to-fine representations within a single vector. `voyage-code-4` defaults to 1024 dimensions and also supports 256, 512, and 2048. Passing `output_dimension` makes the API return shorter vectors directly, with no custom step.

Using the `voyageai` Python package:

```python
import voyageai

vo = voyageai.Client()
embd = vo.embed(
    ["def add(a, b): return a + b"],
    model="voyage-code-4",
    input_type="document",
    output_dimension=256,
).embeddings
```

Each returned vector has 256 dimensions.